**Q: I keep seeing "query broadening" mentioned for the enterprise-search plugin and I can't picture it. What would it do to an actual search phrase?**

Query broadening means making a search less restrictive when the initial queries return too few results. The plugin's search-strategy skill, in anthropics/knowledge-work-plugins, shows it with this sample progression:

```
Original: "PostgreSQL migration Q2 timeline decision"
Broader:  "PostgreSQL migration"
Broader:  "database migration"
Broadest: "migration"
```

The first step drops "Q2 timeline decision" and leaves "PostgreSQL migration". The second swaps the specific term "PostgreSQL" for the more general "database". At its broadest, the sample query is the single word "migration".